# Design note: one simulated device, two drivers

In Claude Code Desktop on macOS, the iOS Simulator pane (public beta) shows the simulated iPhone or iPad on which Claude installs and tests an app. The person at the Mac and Claude operate the same device. There is a single app state, and either party can change it.

**Your taps count as input to Claude's view.** Whatever screen you navigate to is the state Claude sees. This gives a direct way to aim a check: tap through to the screen in question, then ask Claude about it.

**Your taps can also distort a check.** A tap made while Claude is testing could shape the outcome. The pane signals these periods with a badge above the screen that reads **Claude is using this device**. Hold off tapping until it clears, so that the result reflects the app rather than your input.

**Claude's access doesn't depend on the pane's visibility.** Minimizing leaves the device visible at a small size. Closing the pane, whether full-size or minimized, leaves the device attached and running unless it goes unused long enough to shut down. In both cases Claude can still use it. On Claude Desktop v19.9903.0 or later, a simulator that the app booted shuts down after about 60 minutes without use, once Claude is idle in every local session, and a pane showing the device on screen counts as use.

**You can keep a record of what the device shows.** **Cmd+S** saves a screenshot and **Cmd+R** saves a screen recording, and the pane's capture buttons do the same jobs. Both kinds of file land on your Desktop.